**I'm a developer, not the primary owner. Can I generate my own key for the Claude Enterprise Spend Limits API and tick whatever permissions I need?**

The key comes from your organization's primary owner. The Spend Limits API requires an Enterprise Admin API key, which the primary owner creates in claude.ai, choosing its scopes as part of that step. Work out which HTTP methods your code uses before you ask. `GET` endpoints, such as listing effective limits or increase requests, need `read:spend_limits`. `POST` and `DELETE` endpoints, such as setting an override, clearing it, or approving and denying requests, need `write:spend_limits`. A tool that makes both kinds of call needs both scopes, so name them explicitly in your request to the owner.